**Hearing the result of an action in the Claude for Government Admin Console**

For an admin who relies on a screen reader, saving seats or revoking a key in the Claude for Government Admin Console gained a spoken outcome. For an admin who works by keyboard, focus came back to the control just used and no longer disappeared. People signing in through an emailed link got a similar change, because the page the link opens started reporting its result to screen readers. All three improvements belong to release 2026.08.28.1.